**Hold, run, report: tool handling across pauses**

Holding results back is the first job when a Claude API turn with client tools pauses: complete `tool_use` blocks travel back with the other complete blocks, unanswered by any `tool_result`. Running comes second, and only at a `stop_reason` of `tool_use`, covering the calls gathered from every response of the turn apart from skipped calls. Reporting comes last, through a new `user` message holding one `tool_result` for each call that was run, with the token omitted and `resumption` left enabled. This order is the client tool rule of Resumable Messages, a beta feature (`resumption-2026-10-08`).